**Q: Can a prompt on my MCP server tell Claude to call one of that same server's tools, or are the two features unrelated?**

A prompt can name the server's tools in its instructions. In the Model Context Protocol (MCP), a prompt is a pre-written instruction template defined by the server. The Python `format` prompt that Claude Academy uses as an example for a document server takes a document ID, asks Claude to reformat that document in markdown, and points it to the `edit_document` tool:

```python
prompt = f"""
Your goal is to reformat a document to be written with markdown syntax.

The id of the document you need to reformat is:

{doc_id}

Add in headers, bullet points, tables, etc as necessary. Feel free to add in structure.
Use the 'edit_document' tool to edit the document.
"""
```

The text covers the formatting to apply and the tool for making the edit.